Yesterday a locksmith training course added a handler that resends refused lessons to another Claude model. Its author expected each refusal to include something redeemable for a cheaper retry, found nothing, and began looking for a call that would issue one afterward.

A token can't be obtained after the refusal. Fallback credit, in beta on Claude Platform, works through a token attached to a refusal, and a refusal has that token only when its own request had the beta. The header value is:

```
fallback-credit-2026-07-01
```

The fix belongs in the code that sends the first request: include the beta on every request that might be refused. With a token in hand, a retry within 5 minutes has the tokens that the refused request read from its cache billed at the fallback model's cache read price. Without one, they are billed as cache writes.